**Why would editing a number in `output_config` cause prompt cache misses? It isn't even in my messages.**

If that number is the task budget, it does end up in the prompt. A task budget (beta on the Messages API, header `task-budgets-2026-03-13`) is Claude's advisory token allowance for an agentic loop, and it forms part of the rendered prompt. A changed value therefore doesn't match cache entries created under the previous value.

This applies to `task_budget.remaining` too, the optional field that carries a leftover budget from a prior request. When a client decrements it on each follow-up request, every new value invalidates any cache prefix that contains it. To preserve caching, set the budget once on the initial request and avoid changing it client-side.